A line telling the model to delegate may sit in a skill or an agent file as well as in the system prompt. Should Claude Fable 5.2 delegate too much during testing, unneeded lines of that kind should be removed, which is why those files deserve a read before migration. Anthropic's tests found that certain instructions built for earlier models raised cost, caused side effects, or lost their effect. Checking for standing instructions to delegate is one part of the broader review of prompts and harnesses designed for earlier models.